**Do I pay for a compaction attempt that gives me nothing back, and is the conversation stuck after that?**

The attempt is billed, and the conversation isn't stuck. With on-demand compaction on the Claude API (beta `compact-2026-09-04`), a summary exists only if the summarization call finishes normally, with text and without a tool call. Any other ending still returns HTTP 200, with empty `content`. The call appears in `usage.iterations`, showing zero usage when no call could be made.

Read `stop_reason` first, and only then look for the `compaction` block:

```python
# summary is the response to the compaction request
if summary.stop_reason == "compaction":
    history = [{"role": "assistant", "content": summary.content}]
```

In every no-summary case, you can keep your history, carry on, and compact later.